**The 24-hour JSON schema cache**

Up to 24 hours after its last use, a JSON schema sent to Claude's grammar pipeline on `/v1/messages` can remain cached, while the prompts and outputs are not stored. That cached schema is why the zero data retention rating, for Legacy ZDR and Enterprise Frontier Safeguards ZDR (beta), is "Yes (qualified)" instead of a plain "Yes". The HIPAA readiness rating is "Yes". These terms apply to structured outputs and, since the pipeline is shared, to strict tool use (`strict: true` on tools).